The OpenAI SDK compatibility layer for the Claude API ignores a set of OpenAI request fields. They are `logprobs`, `top_logprobs`, `metadata`, `prediction`, `presence_penalty`, `frequency_penalty`, `seed`, `service_tier`, `audio`, `logit_bias`, `store`, `user`, `modalities` and `reasoning_effort`. Setting any of them in a Chat Completions request to a Claude model has no effect.